**Hovering, locating the pointer and viewing the display**

To hover over something with no click, Claude sends a target `coordinate` of the form `[x, y]` to `mouse_move`. Learning where the pointer currently sits needs no parameters: the input is `{}`, the answer is short text such as `X=512, Y=384`, and the action is `cursor_position`. Capturing the whole display as an image is likewise parameterless and is done by `screenshot`. Your application carries out all three, which belong to `computer_toolset_20260801`, the computer use toolset on the Claude API.